Four conditions must all hold before Anthropic can assume a retained-data role on a customer-held Enterprise Frontier Safeguards (EFS) bucket in Amazon S3: the right AWS organization, the right external ID, a source identity listed for that role, and a caller matching `anthropic-storage-broker-*` in Anthropic's AWS account (the pattern in `local.storage_callers`). The Terraform trust policy writes them as follows:

```hcl
Action = "sts:AssumeRole"
Condition = {
  StringEquals = {
    "aws:PrincipalOrgID" = local.anthropic_aws_organization_id
    "sts:ExternalId"     = local.external_id
    "sts:SourceIdentity" = each.value.source_identities
  }
  ArnLike = {
    "aws:PrincipalArn" = local.storage_callers
  }
}
```

That statement is `AnthropicRolesAssumeWithExternalIdAndPurpose`. Setting a source identity is allowed separately by `AnthropicRolesNameTheirPurpose`, which drops only the `sts:ExternalId` line.